An Anthropic service account differs from a workspace API key in a basic way. The key is itself a credential, while the service account is a named, non-human identity that has credentials, such as a service account key or a Workload Identity Federation token. Since each workload authenticates to the Claude API as a named service account, auditing which workloads acted as which account becomes easier.